`slack_channel_set_up_settings_conflict` is an HTTP 409 error code in the beta Claude Tag API. It is returned when the request set a Slack channel up and something else then changed the channel or removed it. Nothing of the request's `settings` was stored. The details have the type `BetaSlackChannelSetUpSettingsConflictErrorDetails`.